A pet-sitting marketplace lets owners cancel a search midway. One helper agent may be actively comparing sitters, while another is paused until the app approves a tool call. The developer wonders whether both need stopping before being put away.

In Claude Managed Agents (beta), archiving a session thread succeeds only if it is `idle`. The paused helper waits on `requires_action`, which counts as idle, so it can be archived directly. The busy helper is running and needs a `user.interrupt` first. In the Python SDK:

```python
client.beta.sessions.events.send(
    session.id,
    events=[{"type": "user.interrupt", "session_thread_id": thread.id}],
)
archived = client.beta.sessions.threads.archive(thread.id, session_id=session.id)
print(archived.status, archived.archived_at)
```

Keep `session_thread_id` in the event, because omitting it interrupts every non-archived thread in the session, including the primary. An interrupted child also doesn't send the primary agent its end-of-turn report.